With **Can manage**, a member's power over comments on claude.ai's Security posture page is not limited to that member's own entries. The setting, found in the **Security posture** row of a custom role's **Admin permissions** tab, lets the member replace comments and delete them, including ones that other members saved. **Can view**, the other setting for the page, only lets a member see it and read its comments.